**Decision guide: where the user profile ID goes for each way of calling Claude on Amazon Bedrock**

A user profile ID attributes a Claude request to one of your end customers. Bedrock offers Claude in two forms, and both support user profiles. Claude in Amazon Bedrock is `bedrock-mantle`. Claude on Amazon Bedrock is `bedrock-runtime`, where profiles work with the Messages API, `InvokeModel`, and `Converse`, streaming included. Find your calling method below.

| How you call Bedrock | What to do with the ID |
|---|---|
| Latest SDK client for `bedrock-mantle` | Pass it to the client, which places it in the body. In Python, give `user_profile_id` to `messages.create` on `AnthropicBedrockMantle`. |
| Latest SDK client for `bedrock-runtime` | Pass it the same way as with the `bedrock-mantle` client. |
| Earlier SDK client for `bedrock-runtime` | Add the ID yourself, or the request stays unattributed. |
| `InvokeModel` | Set `user_profile_id` at the body's top level. |
| `Converse` | Set `user_profile_id` within `additionalModelRequestFields`. |

The `bedrock-runtime` client is named `AnthropicBedrock`, and these SDK languages use their own names:

- C#: `AnthropicBedrockClient`
- Go: `bedrock.WithLoadDefaultConfig()`
- Java: `BedrockBackend`
- PHP: `Bedrock\Client`
- Ruby: `Anthropic::BedrockClient`
- Rust: `bedrock::Client`

It ships in the same SDK package for Amazon Bedrock as the `bedrock-mantle` client. Upgrading is not always possible, since certain models require an earlier SDK version. Look up which models those are first. If you must stay on an earlier version, supply the ID yourself to keep requests attributed.